Owen's Zoom App began on one server, and he is about to run several copies of it in production. He wonders whether the place where he keeps users' login tokens still fits.

The Zoom Apps SDK OAuth reference in the Zoom plugin, in Anthropic's knowledge-work-plugins repository, matches four token storage patterns to kinds of apps. A session cookie suits simple single-server apps, which is where Owen started. Redis is the pattern for multi-instance production servers, so it is the match for his new setup. Firestore is listed for serverless apps on Firebase. An encrypted database is listed for complex apps with user accounts. If Owen's app later grows into a complex product with its own user accounts, the reference points him to the encrypted database, and a move to serverless on Firebase would point him to Firestore.